Tomás, a backend developer, left Claude Code working through a long refactor while he was at dinner. Reading the session later, he found this text and wondered whether Claude had sat for hours waiting for him to click something:

```text
Permission for this tool use was denied. It requires approval, and this session has no approval surface
```

Nothing was waiting. Tomás had set `permissions.denyInsteadOfPrompting` to `true`, which makes Claude Code deny any tool call that would otherwise wait on a permission prompt while the turn continues. The denial Claude reads can open with that text. It reports a refused call and is not a prompt.

The setting requires Claude Code v2.1.319 or later and applies from user settings, managed settings, or `--settings`. A call still goes ahead if an allow rule, the permission mode, or auto mode's classifier approves it.